**My MCP tool schema has no `$schema` line. I've always assumed that means draft-07. Right?**

No. Under SEP-1613, the Model Context Protocol (MCP) proposal created on 2025-10-06, a JSON schema embedded in an MCP message MUST conform to JSON Schema 2020-12 when no `$schema` field is present. The `$schema` field is where a schema names its dialect, the JSON Schema version it is written in, so omitting it selects the default of 2020-12.

Your assumption was common before the proposal, when implementations were split between draft-07 and 2020-12. If your schema really is written for draft-07, it has to declare that in `$schema`. SEP-1613 records the design as accepted, so check the current MCP specification and its changelog for later changes.